`BetaClaudeCodeRBACGroupDefaultManagedSettings` is the object returned by `GET /v1/organizations/claude_code/managed_settings/rbac_group_default` in the Claude Code Managed Settings API (beta, Claude Enterprise organizations only). It has three fields: `type`, `settings` and `updated_at`. The value of `type` is always `claude_code_rbac_group_default_managed_settings`. An example 200 response looks like this:

```json
{
  "settings": {
    "foo": "bar"
  },
  "type": "claude_code_rbac_group_default_managed_settings",
  "updated_at": "2019-12-27T18:11:19.117Z"
}
```